**One activity type for several kinds of tag key change**

Archiving a tag key for Claude projects, reactivating it, adjusting its settings, or switching which values it accepts are all logged under a single type in the Compliance API feed (`GET /v1/compliance/activities`). The kind of change is read from the `action` field. Archiving and its reversal appear as `archived` and `unarchived`. Setting changes appear as `prompt_on_new_projects_updated`, `allow_on_chats_and_sessions_updated` or `require_on_chats_and_sessions_updated`. A switch in accepted values appears as `allowed_values_changed`, and the remaining possible value is `unspecified`. The shared type is `claude_project_tag_key_updated`.